**Migrated off the prefill, added the system prompt. Anything else in the request to touch?**

*It's a one-letter answer call that ran on Claude Opus 4.5 with `max_tokens` at `1`. The target is Claude Sonnet 5.5.*

Raise `max_tokens`. A limit of `1` suited the old request because the prefill, `The answer is (`, ended right before the letter. On a Claude model that doesn't accept a prefill, `max_tokens` has to be high enough for the whole response.

Thinking matters here too. On models where thinking is always on or on by default, thinking tokens count toward `max_tokens`. Claude Sonnet 5.5 (`claude-sonnet-5-5`) uses adaptive thinking when you omit the `thinking` parameter, so leave room for those tokens as well as the letter. The same applies to always-on models such as Claude Opus 5.6 and Claude Sonnet 5.6.